**Q: We're about to roll out Claude Cowork and most people only use it to ask questions. Should I push everyone to department plugins within a month?**

Anthropic's Claude Cowork maturity model says that isn't necessary: nobody needs to reach Level 4, the stage with a plugin for every department, in the first month. Asking questions in chat is Level 0, which Anthropic's guide "Deploying Claude across your organization" describes as where almost everyone is and "a perfectly fine place to be on day one." The guide defines the job of a deployment more modestly: get every user one level higher than they currently are, and make sure the path upward is paved.